**`claude_user_seat_tier_updated`**

In the Compliance API activity feed (`GET /v1/compliance/activities`), `claude_user_seat_tier_updated` records that an organization member's seat tier was changed. Two fields describe the change, and null has a specific meaning in each. A null `previous_seat_tier` means the member previously had no seat assigned. A null `current_seat_tier` means the member's seat was removed.